To keep its stored history tidy, a gym's membership-support bot saves only the text of each Claude reply and rebuilds `messages` from those strings on the next turn. Its loop wraps the beta tool runner of the `anthropic` Python SDK 1.x, and the developer has just enabled server-side compaction, in which the Claude API condenses a long conversation:

```python
runner = client.beta.messages.tool_runner(
    ...,
    betas=["compact-2026-01-12"],
    context_management={"edits": [{"type": "compact_20260112", "trigger": {"type": "input_tokens", "value": 100_000}}]},
)
```

The text-only habit now has to go. With `compact_20260112` enabled, `message.content` can include compaction blocks, and a loop that rebuilds `messages` itself must append the full `message.content`, those blocks included. Extracting just the text would drop them. The bot should therefore store each reply's content whole and pull out the text separately when it displays an answer to a member.